On Monday, a freelance designer named Owen sent a client a link to his Claude conversation about landing page copy. On Tuesday he kept going in the same chat and got a much better headline. The client replies, puzzled, that she sees no new headline at the link.

This is how shared chats work in Claude. The link shows a snapshot containing all messages sent before Owen shared the chat, including any artifacts. Anything he sends afterward stays private, so Tuesday's exchange never reached the client.

To bring her up to date, Owen opens the share dialog with the "Share" button in the upper right corner of the chat and clicks "Update shared chat." Until he does that, he can keep experimenting in the conversation without the later messages appearing to her.